`Microsoft.Extensions.AI.Abstractions` is the .NET library that contains the `IChatClient` interface, and the Anthropic C# SDK ships an implementation of that interface for the Claude API. Because of it, `AnthropicClient` can be used with other libraries that integrate with these core abstractions, and so can `Anthropic.Services.IBetaService`. On an `AnthropicClient`, the `AsIChatClient` method takes a model ID and exposes the client as an `IChatClient` for that model:

```csharp
using Anthropic;
using Microsoft.Extensions.AI;

AnthropicClient client = new();

IChatClient chatClient = client.AsIChatClient("claude-opus-5-6");
```